Turning the contents of a virtual data room (VDR) into a categorized list of diligence issues, written in the team's house format, is one of the M&A tasks that Anthropic's Corporate Counsel Plugin handles. The plugin reads the VDR documents and pulls out the issues by category. The command takes a folder argument and belongs to the M&A module:

```
/corporate-legal:diligence-issue-extraction [folder]
```